**The doca-bench skill just measures RDMA throughput, on any DOCA version, correct?**

Both parts are mistaken. The `doca-bench` skill in the NVIDIA DOCA plugin, listed in the Claude marketplace, runs the `doca_bench` tool, and the listing specifies DOCA 2.7.0 or newer. Throughput is one of four measurements: the others are bulk latency, precision latency, and maximum bandwidth. RDMA is likewise one target among nine. The targets named in the listing are RDMA, Compress, AES-GCM, SHA, DMA, EC, Ethernet, Comch, and GPUNetIO. The two names differ by one character: the skill is written with a hyphen, `doca-bench`, and the tool it runs is written with an underscore, `doca_bench`.